**Two `tool_use` blocks, one quick and one taking minutes**

A coding agent on the Claude API gets back two `tool_use` blocks together: a custom `run_tests` call that needs 4 minutes and a quick file lookup. The application can mark the test run as still going and give the lookup its final answer in the same message:

```json
{
  "role": "user",
  "content": [
    {
      "type": "tool_result",
      "tool_use_id": "toolu_01",
      "content": "Started job 12. The tests are still running.",
      "status": "running"
    },
    {
      "type": "tool_result",
      "tool_use_id": "toolu_02",
      "content": "Found 3 matching files."
    }
  ]
}
```

This needs a model supporting async tools, a declared wait tool (`wait_20261101`), and a custom tool, defined in the request, behind each running result. Calling multiple tools in one response is called parallel tool use, and the `run_tests` call here is an async tool call within it.